**Q: I'm new to this. After Claude pulls a company's financials with the dcf-model skill from anthropics/financial-services, does it check them at all, or does it go straight to projecting?**

A: It checks them. The dcf-model skill in the model-builder plugin, which builds discounted cash flow valuations, includes a five-item validation checklist in its data retrieval step. Claude verifies whether the company has net debt or net cash, which the skill calls "critical for valuation." It confirms diluted shares outstanding, looking for recent buybacks or issuances. Historical margins are validated against the business model, and revenue growth rates are cross-checked with industry benchmarks. Finally, Claude verifies that the tax rate is reasonable, which the skill puts at typically 21-28%.